A sixth-grade teacher uploads a lesson from the published curriculum his school uses and asks for leveled worksheets. He wonders whether the story problems and closing questions will be copied word for word from the student book.

If that curriculum is Illustrative Mathematics (IM), the instruction is that they must not be. For copyright reasons, the math reference of Anthropic's `k12-lesson-differentiation` skill tells Claude not to reproduce IM student-facing text verbatim. Three kinds of IM material are named: problem contexts, activity narratives and cool-down prompts. All must be rewritten as original content.

The skill still takes the curriculum into account. It tells Claude to check first for signs of IM use, such as the curriculum's name, IM terminology or an uploaded IM teacher guide, and, if confirmed, to use IM discourse language and structures in the teacher plan.